**What triggers a temporary ban in the claude-code-action community, and what's off limits while it lasts?**

Temporary Ban, the third of four enforcement levels in the Code of Conduct of Anthropic's anthropics/claude-code-action repository, is for a serious violation of community standards, including sustained inappropriate behavior. The person is barred from any sort of interaction or public communication with the community for a specified period of time. During that period, no public or private interaction with the people involved is allowed, and this includes unsolicited interaction with those enforcing the Code of Conduct. Breaking these terms may lead to a permanent ban.